Working from a borrowed laptop, Sipho uses Claude Code on the web, where his work runs in a cloud session. He tries to view a report file from the session and it won't open. He needs to know whether the file is gone or whether something is stopping the session from reading it, since the two problems call for different next steps.

The file card shown in that situation carries the answer. According to the Claude Code 2.1.281 release notes of September 23, 2026, Claude Code on the web improved the card that appears when a cloud session can't open a file. It began stating which of two causes applied: the file no longer exists, or the session's permission settings block reading it. Sipho reads the card, and if permissions are named, those settings are what he examines.